A freelance developer, Farah, has just built her first Model Context Protocol (MCP) server and wants to chat with it rather than poke at it by hand. She vaguely remembers installing a Claude app on this laptop many months ago and never opening it again.

Claude for Desktop works as an MCP host, the application that connects to a server so its tools can be used. MCP servers can connect to any client, but Claude for Desktop is a simple one to test with. Testing this way requires the app to be installed, and the latest version is available at https://claude.ai/download. Anyone who already has Claude for Desktop should make sure it is updated to the latest version first.

Farah therefore updates her old installation before doing anything else. Only then does she move on to adding her server to the app's configuration file, `claude_desktop_config.json`.